**Design note: maintaining Sampling support in an existing MCP client**

Our client implements Sampling, the Model Context Protocol (MCP) feature that lets servers request LLM completions through a client. Protocol version `2026-07-28` deprecates it (SEP-2577) and keeps it in the specification for at least twelve months after that revision's release. These decisions cover the period in which we still support it.

**Model selection.** Servers send preferences such as these:

```json
{
  "hints": [
    { "name": "claude-3-sonnet" },
    { "name": "claude" }
  ],
  "costPriority": 0.3,
  "speedPriority": 0.8,
  "intelligencePriority": 0.5
}
```

Clients SHOULD respect model preference hints, so we evaluate them in order and match each as a substring against the names of the models we have. They remain advice. The client makes the final selection and MAY map a hint to an equivalent model from a different provider.

**Request volume.** We rate-limit sampling requests. Rate limiting is a security recommendation addressed to clients, at the SHOULD level.

**Failures.** We considered repeating the initial call with an error message attached whenever sampling fails, and decided against building it. The specification does not ask for that replay, since a server using the `InputRequiredResult` pattern is not holding out for an answer.

**Refusals.** A user who declines a sampling request gets the same handling. The client can stop there without resending the initial call to announce the refusal, for the same reason: under `InputRequiredResult`, no response is being awaited by the server.